A finance-minded founder, Adaeze, adds up token counts after each agent turn to estimate what a customer's session costs. Her totals look too low, and she cannot tell which of the two usage fields on a result she should trust.

Version 0.3.223 of the Claude Agent SDK for TypeScript documented the difference for stream-json results:

- `usage` is main-loop-only and per-turn.
- `modelUsage` is cumulative, covers all query-pipeline calls, and is the field for cost accounting.

Adaeze was summing `usage`, which leaves out calls made outside the main loop. She should switch to `modelUsage`. Because `modelUsage` is cumulative, she should take the latest value rather than add the values from successive results, which would count the same calls more than once. `usage` still suits a per-turn view of the main loop.